**SEP-3392: stages assigned to existing `ext-` repositories**

SEP-3392, titled Extension Lifecycle, is a Final process proposal for the Model Context Protocol (MCP), created 2026-09-25. It sorted the existing official extension repositories into maturity stages. `ext-apps` and `ext-auth` were classified as Stable, with their specifications placed in `specification/stable/`. `ext-skills`, `ext-tasks` and `ext-server-card` were classified as Beta, with their specifications placed in `specification/beta/`. None of the repositories was renamed, because the directory holding the specification shows the stage.